`role_ids` is a List of String attribute on each item of the `anthropic_beta_rbac_groups` data source in the Anthropic Terraform provider, which is in public beta. It holds the RBAC (role-based access control) Role IDs attached to that RBAC Group. Role attachment is managed in the admin settings and is read-only on this API, so `role_ids` reports the attachments without offering a way to change them.